Client profiles, goals, life events and commitments captured during conversations can reach Claude through the connector for Zocks, the AI meeting assistant for financial advisors. Client records and meeting history, used for onboarding, meeting prep and follow-up, arrive by a different route: the Wealthbox connector. Both belong to the set of new connectors that Anthropic announced with Claude for Financial Advisors.